A consultant automating a school's timetable software wants one Claude model to operate the screen and a stronger one to give planning advice. He needs the exact request.

Anthropic's May 13, 2026 example enables the advisor tool (beta) together with computer use:

```python
response = client.beta.messages.create(
    model="claude-sonnet-4-6",
    max_tokens=16000,
    betas=["advisor-tool-2026-03-01", "computer-use-2025-11-24"],
    tools=[
        {
            "type": "advisor_20260301",
            "name": "advisor",
            "model": "claude-opus-4-7",
        },
        {
            "type": "computer_20251124",
            "name": "computer",
            "display_width_px": 1280,
            "display_height_px": 720,
        },
    ],
    messages=[...],
)
```

The top-level `model`, `claude-sonnet-4-6`, is the executor, which runs the agent loop. The advisor model, `claude-opus-4-7`, is named inside the `advisor_20260301` tool entry and supplies plans or course corrections when consulted. Both betas appear in `betas`, one for each tool. The `computer_20251124` tool, named "computer", declares a 1280 by 720 coordinate space through `display_width_px` and `display_height_px`, and click coordinates come back in that space.